**Credentials for the Claude Managed Agents examples (Anthropic Terraform provider)**

The Claude Managed Agents examples in anthropics/terraform-provider-anthropic are `quickstart`, `scheduled-deployment`, `coding-agent`, `multi-agent-team`, `multiple-identities` and `bedrock`. These configurations need an API key or a profile for the target workspace. The one exception is `bedrock`, which creates its resources on Amazon Bedrock and needs AWS credentials. All six are complete configurations for the Anthropic Terraform provider and sit under `examples/managed-agents/`.